**Reviewing a pull request that adds a third-party tokenizer library to estimate Claude prompt sizes locally. The author is torn between `tiktoken` and `gpt-tokenizer`. Which should I approve?**

Neither. Any estimate from `tiktoken`, `gpt-tokenizer` or a similar tokenizer is wrong for Claude models. `tiktoken`, for instance, is OpenAI's tokenizer and comes in about 15-20% under Claude's count on typical text, and further under on code or non-English input.

Ask the author to call the Claude API's `count_tokens` endpoint, `POST /v1/messages/count_tokens`, which gives accurate counts. It's `client.messages.count_tokens` in the Anthropic Python SDK and `client.messages.countTokens` in the TypeScript SDK. Check that the call passes the same model ID the application uses for inference, because counts are model-specific.